**Linking each agent change to a principle**

A learner who watches an inventory agent being refactored needs to know which general idea each edit illustrates. For that reason, the paragraph that precedes an edit is meant to tag the change with one of four labels, namely scope, policy-as-skill, typed-contract or compute-over-context, alongside describing the problem and the fix. The list comes from the CLAUDE.md that guides Claude Code in Anthropic's StockPilot workshop, found in the `agent-decomposition` folder of anthropics/cwc-workshops.